# Worked example: calling a weather tool over MCP

A Model Context Protocol (MCP) client has already sent `tools/list`, the discovery request, and found a tool named `weather_current`. It now wants the weather in San Francisco in imperial units. On protocol version `2026-07-28`, the client executes the tool with the `tools/call` method.

```json
{
  "jsonrpc": "2.0",
  "id": 3,
  "method": "tools/call",
  "params": {
    "name": "weather_current",
    "arguments": {
      "location": "San Francisco",
      "units": "imperial"
    },
    "_meta": {
      "io.modelcontextprotocol/protocolVersion": "2026-07-28",
      "io.modelcontextprotocol/clientInfo": {
        "name": "example-client",
        "version": "1.0.0"
      },
      "io.modelcontextprotocol/clientCapabilities": {
        "elicitation": {}
      }
    }
  }
}
```

The message is standard JSON-RPC 2.0, and its unique `id` of `3` ties the response back to this request. Inside `params` are three parts:

- `name` repeats the discovered name exactly, so that the server can tell which tool to run. A simplified name is not a substitute.
- `arguments` holds the inputs that the tool's `inputSchema` defines. For this tool, `location` is required, while `units` is optional and defaults to `"metric"`.
- `_meta` holds the protocol version and the client capabilities, both mandatory on every MCP request. It also holds the client's identity in `clientInfo`, which clients should send unless they are configured not to.

The server replies:

```json
{
  "jsonrpc": "2.0",
  "id": 3,
  "result": {
    "resultType": "complete",
    "content": [
      {
        "type": "text",
        "text": "Current weather in San Francisco: 68°F, partly cloudy with light winds from the west at 8 mph. Humidity: 65%"
      }
    ],
    "_meta": {
      "io.modelcontextprotocol/serverInfo": {
        "name": "example-server",
        "version": "1.0.0"
      }
    }
  }
}
```

The output arrives in `content`, an array of content objects. This reply has a single text object, but the array form lets a tool answer in several formats, including text, images and resources.